A business intelligence lead at a bank has a 15,000-word description of the company's financial tables. Claude needs it for some questions but not most, and he doesn't want it filling up every conversation.

The `references/` folder of a skill is the place for it, according to the skill-creator skill in Anthropic's financial-services repository. That folder holds documentation Claude should consult while working: database schemas, API documentation, domain knowledge, company policies and detailed workflow guides. The guide's example for financial schemas is `references/finance.md`. References keep `SKILL.md`, the skill's main instruction file, lean, because the guide says they are loaded only when Claude determines they are needed. Since his document is larger than 10k words, the guide's best practice also applies: include grep search patterns in `SKILL.md` for the large file.